**Lab exercise: finding what a thin tool definition leaves unsaid (Claude Messages API)**

*The material.* A student passes this user-defined tool in the `tools` parameter of a request to `claude-opus-5-6`:

```json
{
  "name": "get_stock_price",
  "description": "Gets the stock price for a ticker.",
  "input_schema": {
    "type": "object",
    "properties": {
      "ticker": {"type": "string"}
    },
    "required": ["ticker"]
  }
}
```

*Task 1. Name the weakness.* The description is a single short sentence, and `ticker` has a type but no `description` of its own. Claude is left with many open questions about how the tool behaves and how to use it.

*Task 2. List what a rewrite must cover.* A good version says what the tool does, when to use it, what data comes back and what `ticker` means. For this tool, that could be: it returns the latest trade price in USD for a symbol on a major US exchange such as NYSE or NASDAQ, it suits questions about a stock's current price, and `ticker` is a symbol like AAPL for Apple Inc.

*Task 3. Decide whether to add `input_examples`.* This optional field supplies concrete valid inputs, and the tool may carry it because user-defined tools accept it. Only some Anthropic-schema client tools do; the `input_examples` row in the tool reference's Tool definition properties table settles which kinds. Examples show Claude the formats to use, the way to structure complex inputs and the occasions for including optional parameters. With one required string, this tool has no nesting and nothing optional, so the description is the first thing to repair.

*Task 4. Price a later change.* Suppose the tool grows nested objects, optional parameters or format-sensitive inputs, which is where examples are particularly useful. They travel in the prompt next to the schema, at about 200 input tokens for a nested example and about 100 for one with a few flat values.